**Finding where an add-on to the spec gets submitted**

Devon has written a draft that adds an authorization capability on top of the Model Context Protocol (MCP). It currently sits in a personal repository, and he is unsure which project should receive it and who looks after that project.

The destination is the GitHub repository `modelcontextprotocol/ext-auth`, at `https://github.com/modelcontextprotocol/ext-auth`. MCP authorization extension specifications land there by pull request, and the MCP Authorization Interest Group is the repository's steward. Devon can therefore present his draft on the group's call or in an `#auth-ig` Discord thread for feedback, and submit it as an ext-auth pull request through the normal SEP process. Stewardship does not mean the group accepts extensions; it gives feedback and signals support, and acceptance remains with Maintainers and Core Maintainers.